**Can I keep only the text when replaying Claude's reply?**

*To tidy my history, I pull the text out of each Messages API response and discard the other blocks before sending it back. Any harm in that?*

Send the `content` back unchanged. A Claude Messages API response can hold more than text: its `content` array may include `thinking` and `tool_use` blocks. During tool use, those blocks must return exactly as they arrived, so dropping or editing them breaks that requirement. Pass the whole array as the `assistant` message. In Python, with `message` as the response and `messages` as your history list:

```python
messages.append({"role": "assistant", "content": message.content})
```

Your next `user` message goes after that entry.